**Worked Example: A Multi-Step Claude Code Plugin Command**

The command-development reference in the plugin-dev plugin (`anthropics/claude-plugins-official`) includes a workflow command that chains three steps. It relies on `${CLAUDE_PLUGIN_ROOT}`, the variable that holds the plugin directory's absolute path, and on `$1`, the first positional argument.

```markdown
---
description: Complete plugin workflow
allowed-tools: Bash(*), Read
---

Step 1 - Prepare: !`bash ${CLAUDE_PLUGIN_ROOT}/scripts/prepare.sh $1`
Step 2 - Config: @${CLAUDE_PLUGIN_ROOT}/config/$1.json
Step 3 - Execute: !`${CLAUDE_PLUGIN_ROOT}/bin/execute $1`

Review results and report status.
```

Steps 1 and 3 are bash execution, and step 2 is a file reference in which the argument picks the config filename. A fixed file loads the same way, as in `@${CLAUDE_PLUGIN_ROOT}/config/deploy-config.json`. Several arguments can be passed together:

```markdown
Run: !`${CLAUDE_PLUGIN_ROOT}/bin/process.sh $1 $2`
```

A command that loads configuration should first confirm the file is present. The reference's recommended check prints a status word and falls back to defaults when the file is missing:

```markdown
---
description: Use plugin config if exists
allowed-tools: Bash(test:*), Read
---

!`test -f ${CLAUDE_PLUGIN_ROOT}/config.json && echo "exists" || echo "missing"`

If config exists, load it: @${CLAUDE_PLUGIN_ROOT}/config.json
Otherwise, use defaults...
```

The reference also advises recording the plugin's layout in an HTML comment, between `<!--` and `-->`, inside the command file. Its sample comment lists `scripts/analyze.js` as the analysis script, `templates/` as report templates and `config/` as configuration files, all under `${CLAUDE_PLUGIN_ROOT}/`.